Tom manages a group of clinical reviewers at a health insurance payer. Cases wait too long before anyone forms a first view on them, and he has no engineers available to build a tool from the ground up. He asks whether anything for Claude already targets this work.

The Prior Auth Review sample skill is designed for this audience: payer clinical reviewers who need to significantly reduce the time to initial recommendation without writing code from scratch. It digests request packet documentation, performs initial checks for a human reviewer to verify, summarizes the argument for medical necessity from extracted clinical data, and confirms that required documentation is present. Tom's team can upload it as a ZIP file in Claude.ai or install it in Claude Code. Since it is a sample, they should read the README.md file first and adapt the skill to their workflows.